**Normalized ranges and duplicates in an IP allowlist replace**

A range sent as `10.0.0.5/24` to the Claude API's Replace IP Allowlist endpoint (beta) comes back as `10.0.0.0/24`, because the response normalizes every range. Listing the same network twice is rejected with the 400 error `ip_allowlist_duplicate_range`. Entries can be single addresses or CIDR ranges, in IPv4 or IPv6, and together they must form the full list the organization wants to keep. On `POST /v1/organizations/ip_allowlist`, these strings go in the `ip_ranges` array of the request body.